Raising effort for one hard step of a Claude API conversation does not have to discard the prompt cache, but the cache-preserving route is not open to every request. Model support is not enough if the request's `thinking` setting is unsupported, and the reverse is equally true. An unsupported pairing does not fall back to a cache miss; the request fails with HTTP status 400. The feature is per-message effort, as distinct from the top-level `effort` parameter.